The operations director at a small asset manager is drawing up next year's software budget. Her analysts have asked to query Daloopa and S&P Global data through Claude, and she has penciled in a single line item, assuming one purchase covers everything.

She should plan for two requirements. Access to the financial data provider connectors needs Claude for Financial Services, the solution that includes Claude Enterprise with specialized financial analysis capabilities. It also needs valid licenses to connect to the data providers the firm prefers. These connectors, built on the Model Context Protocol (MCP), link Claude directly to each provider, and both requirements apply. So the director checks which provider licenses the firm holds, and she contacts Anthropic's Sales team or visits the AWS Marketplace for pricing and implementation details on Claude for Financial Services.